**Q: New to the Claude API here! I pasted a harmless program into Claude Fable 5.1, asked if it compiles, and got `stop_reason: "refusal"`. What did I do wrong?**

The wording of the question is a likely cause. Claude Fable 5.1 runs safety classifiers, and `stop_reason: "refusal"` is what a blocked request returns. Sometimes a benign request is blocked by mistake, which is called a false positive, and compile-check phrasing makes that more probable. Rephrase the request as a question about bugs.

More likely to be flagged:

```text
Does this program compile without errors?
```

Ask this instead:

```text
Are there any bugs in this program?
```

If the program is written in a lesser-known language, that also raises the chance of a false positive.